**OpenTelemetry spans from the Anthropic SDK**

OpenTelemetry tracing in the Anthropic SDK can produce two kinds of spans, a span being the trace record of one operation. The SDK can emit one span for each request that it sends, and one for each tool use that its tool runner (the SDK component that runs tool uses) executes. You view these spans in your observability platform, where they appear nested in your application's own traces.